# Plan review: rolling out a customer-managed key on Claude Platform

A teammate proposed this plan for a customer-managed key (CMEK), the key held in our key management service for Anthropic to encrypt workspace data with. We have access through Enterprise Frontier Safeguards (in beta), and the workspace uses customer-owned storage. Review comments follow each item.

> 1. Reuse the bucket's key as the CMEK.

Change this. The two must be different keys. The bucket's key is made with the bucket and encrypts it. The customer-managed key is made separately in the key management service, and only that one gets attached to the workspace.

> 2. Create the key, then pick it in the Console.

A step is missing: register the key with Anthropic after creating it. Then open the Data retention page (https://platform.claude.com/data-controls/retention), select the workspace at the top, pick the key under **Encryption key**, and save. Each workspace needs this done individually.

> 3. Try a test key first and replace it with the real one later.

That won't work in the same workspace. Attachment is permanent, with no detach and no swap. A different key on Claude Platform requires a new workspace. Rotating material within one key is fine.

> 4. Fall back to Legacy ZDR if needed.

Remove this. On Claude Platform, switching to **Legacy ZDR** is unavailable once a key is attached.

> 5. Use identical steps for our Google Cloud deployment.

Claude Models on Google Cloud (Anthropic managed) differs. The Claude Console is opened from the Google Cloud console, `roles/claude.admin` replaces Organization Admin, and a key works without a bucket.